**Questions about streaming, caching and server workload in MCP sampling with tools**

Sampling lets a Model Context Protocol (MCP) server request model output from the client. These answers describe SEP-1577 (Sampling With Tools, created 2025-09-30), which is preserved as a historical record and does not reflect later protocol changes.

*My sampling calls run for a long time. Did SEP-1577 add streaming?*
No. It acknowledged that streaming could matter for longer-running or latency-sensitive cases, and left it out of scope, observing that it would play better with streaming support in MCP tools.

*Can a server mark cache points the way the Claude API allows?*
Not under this SEP. Explicit cache points with TTL (time-to-live) semantics were listed as a follow-up option, next to implicit caching guidelines written as SHOULDs. Anthropic could implement the explicit form easily, but the SEP judged it unlikely to be approved if it proved hard for other implementors.

*Was a cache key considered?*
Yes, also as an out-of-scope idea modelled on the OpenAI API: a whole-prompt or prompt-prefix cache with an explicit key. It implicitly supports cache updates and spares users from working out where the shared prefix ends. It is possibly harder to build and more storage inefficient.

*Could the server avoid feeding tool results back itself?*
A follow-up idea covered that. The server would allowlist its own tools in the request with a definition such as `{ type: "server-tool"; name: string; }`, and the client would call them in an agentic loop, so the server would neither call tools nor inject results into later sampling calls.

*Would server-side state survive in that arrangement?*
The SEP said that propagating the mcp-session-id could preserve the use of server-side session context and caching. It called the idea safe because only that server's tools are involved.